A code reviewer on a bowling alley's scorekeeping system flags the routine that saves season averages from Claude to disk: it opens three resources and closes none of them.

The C# pattern for downloading from the Claude Files API disposes each one as it is declared:

```csharp
using System.IO;
using Anthropic;

AnthropicClient client = new();

using var download = await client.Files.Download("file_011CNha8iCJcU1wXNR6q4V8w");
await using Stream body = await download.ReadAsStream();
await using FileStream target = File.Create("output.csv");
await body.CopyToAsync(target);
```

The `HttpResponse` in `download` gets `using var`. The incoming stream `body` and the local file `target` both get `await using`. `CopyToAsync` then moves the content into `output.csv`. Only two namespaces are imported, `System.IO` and `Anthropic`. The call sends no beta header and depends on version 12.41.0 or later of the Anthropic C# SDK.